**Getting structured detail on why Claude's output stopped**

For more than the bare `stop_reason`, an application using the beta Messages API on Claude Platform can read a structured object describing why output ended. That object is present only when there is additional detail to give, and otherwise the value is `null`. Its field name is `stop_details`, of type `BetaStopDetails`. Separately, the generated message never varies in its conversational role: `role` holds `"assistant"` in every response.